Five Claude Messages API stop reasons have two sets of handling steps, and which set applies depends on the request. The five are `refusal`, `pause_turn`, `tool_use`, `model_context_window_exceeded` and `max_tokens`. An ordinary request uses the general guidance, for example raising `max_tokens` after a truncation. A request that turns on the feature for spreading a single turn over multiple requests uses that feature's own procedure, and the general samples don't apply. That feature is Resumable Messages, and it is in beta.